Before asking an AI tool for differentiated instructional material, a teacher can check the request for four elements. Does it say which standard or learning target the material supports? Does it convey the range of learners in the classroom? Does it include one or more specific accommodation needs? Does it explain what students will do with the result? Those four elements make up the Description prompt that teachers draft in the "Differentiated materials challenge," an exercise in Claude Academy's "AI Fluency for K-12 Educators" course.